Contribution data in the Claude Code analytics dashboard (public beta, Claude for Teams and Claude for Enterprise) typically appears within 24 hours after contribution metrics are enabled, and it updates daily. If the dashboard shows a "Data processing in progress" message, the step to take is checking back in a few days. Should data still not appear, a GitHub admin should confirm that the Claude GitHub app is installed.